# Questions developers ask about Anthropic's 16,384-token cap results

**What did the test look like?**
Anthropic took an internal set of about 130 repository tasks and ran each one once through a plain API agent loop. The variable was the output cap, the most tokens the model may write in one turn. It was set to 16,384, 64,000 or 128,000 tokens. In the Claude Opus 5.5 and Claude Fable 5.2 runs, any turn that hit the cap ended the whole attempt.

**How much did the lowest cap hurt Claude Fable 5.2?**
It hurt a great deal. Running at `high` effort, its default on the Messages API, Fable 5.2 solved 19.5% of tasks in one 16,384-token run and 21.1% in another. Single runs at 64,000 and 128,000 tokens solved 77.4% and 78.2%.

**Could an attempt that the cap ended still pass?**
It happened, but seldom. Among attempts ended by the 16,384-token cap, 20 of 226 passed for Claude Fable 5.2, 9 of 117 for Claude Fable 5.1, and 1 of 66 for Claude Opus 5.5.

**Is 16,384 tokens therefore too low for any coding agent?**
No, because one workload showed no loss. On August 26, 2026, Claude Fable 5.1 at its default effort ran a 100-problem subset of SWE-bench Pro once per cap. It solved 94 problems at 16,384 tokens and 94 at 64,000. That subset was stratified from a 482-problem set, and its scores are not comparable to scores on that larger set.

**What should I take from the two results together?**
The repository tasks and the SWE-bench Pro subset gave different answers, and they involved different task sets. Run your own tasks at the cap you are considering and at a higher one, then count both the solved tasks and the attempts that the cap ended.